While drafting a feature sheet for a help-desk product, a technical writer named Tomás has two blank cells. One asks how browser-based Zoom sessions are encrypted, and the other asks whether a support agent can take over a customer's screen when the customer joined from a web page.

The browser support reference in the partner-built Zoom plugin for Claude (anthropics/knowledge-work-plugins) fills both cells. The Zoom Meeting SDK for Web supports encryption with TLS 1.2 + AES-GCM on Chrome, Firefox, Safari, Edge, iOS/iPadOS and Android. End-to-end encryption (E2EE) is not supported on any of those platforms. Being remote controlled is likewise unsupported everywhere; the reference notes that browsers don't support this.

Tomás lists TLS 1.2 + AES-GCM as available, marks E2EE as unavailable, and writes that web participants cannot be remote controlled.